Templates and design systems in Claude Design become discoverable across their whole organization once they are published. The Claude Compliance API logs that step in the feed returned by `GET /v1/compliance/activities`, with an optional `project_type` whose two values are "template" and "design_system". The type to look for is `design_project_published` (object `DesignProjectPublished`), which is distinct from `design_project_artifact_published`, the record of content published as a claude.ai artifact.